# Decision Guide: Mode, Shape and Units for a Zoom Layers App

Three choices shape an app built on the Zoom Apps SDK's Layers API. The options below follow the reference in the Zoom plugin of anthropics/knowledge-work-plugins.

**Which mode?** For a podcast, talk show or classroom, choose Team mode, the `immersive` view with the `person` cutout, which shows background-removed participants on a canvas. For presentations or branded meetings, choose Presentation mode, the `immersive` view with the `rectangle` cutout and full-width video tiles. For branding, name tags or effects on the user's own feed, choose Camera mode, an overlay that uses off-screen rendering. A design that wants tiles and a camera overlay together is possible, since Camera mode and Presentation mode can run at the same time. Whatever the choice, the Controller, a sidebar app that coordinates the Layers modes, is required.

**Which cutout shape?** Pick `"person"` (v5.9.3+) to cut away the background with AI segmentation, or `"rectangle"` (v5.11.0+) for a rounded rectangle. From v5.11.3, `"standard"` gives full uncropped video, and `"circle"`, `"square"` and `"verticalRectangle"` are also available. Squared corners call for `"standard"`, because the reference says all the other shapes have 30px rounded corners.

**Which units?** Position and size parameters share one type:

```typescript
type PixelValue = `${string}px` | `${string}%` | number;
```

Write `"100px"` to work in CSS reference pixels, `"50%"` to size relative to the container or view, and a bare number such as `1280` to address raw physical pixels.